To keep its cloud footprint small, a podcast-editing startup wants one storage bucket for everything Claude-related. It has two Anthropic organizations: one carries its customers' traffic and the other covers its staff's internal use of Claude. The infrastructure lead intends to point both at the same bucket.

That plan fails once the bucket is attached during setup of an Enterprise Frontier Safeguards (EFS) workspace on Claude Platform. From then on, no other Anthropic organization can use that bucket for customer-owned storage. If the startup attaches it in the customer-facing organization, the internal organization would need a different bucket for customer-owned storage. Merging the two organizations isn't a way around this, since customers' traffic and internal use are meant to stay in separate organizations. The lead should decide which organization gets the bucket before attaching it.